**Everything is configured, but does it work?**

Aaliyah has finished connecting her nonprofit's donor API so that Claude can reach it from Slack with signed tokens. The settings look right, and the fundraising team starts using it on Monday. She wants evidence before then.

For a Claude Tag federated connection, a system connected under **Federated agent access**, the confirmation is a live trial. Aaliyah opens one of the Slack channels where the connection applies and asks Claude to make a small request to the donor API. She then checks two places: Claude's reply in the channel and the logs of her own system.

The choice of conversation matters. No token is issued until the connection has been applied to the channel, and federated connections don't work in one-to-one direct messages from members who have connected a Claude account.